# Following one task through Claude Managed Agents

Suppose a developer named Tomasz wants an autonomous agent to write a small script. He uses Claude Managed Agents, which is in beta. He could let Claude Code do the setup by entering this command there:

```text
/claude-api managed-agents-onboard
```

He decides to trace the workflow by hand instead, so that he sees each of the four core concepts: agent, environment, session and events.

**First, the agent.** Tomasz creates the definition that names the model, the system prompt and the tools.

**Second, the environment.** He sets up the configuration that determines where the work will run.

**Third, the session.** He starts a session, which is a running instance of his agent within that environment. The session performs the specific task, writing the script, and generates outputs.

**Fourth, the stream.** He streams the agent's responses. The messages that pass between his application and the agent are called events. His request for the script is a user turn, which is one kind of event. Tool results and status updates are other kinds.

**After the task.** A Managed Agents session is a stateful resource, and its transcript persists until Tomasz deletes it. Finishing the script does not remove that record.

This persistence sits alongside the product's retention status. Claude Managed Agents is not eligible for zero data retention (ZDR). The one exception is self-hosted Managed Agents under Legacy ZDR.